**Waiting didn't fix the report**

Some report rows keep an earlier value, or stay blank, long after the last edit. Once a recent change is ruled out, ask three questions about those rows. Did the usage happen before the tag was set? Does the usage belong to a project at all? Has the project been upgraded? Any of these can explain why a report doesn't show the current value of a project tag, a beta feature of the Claude Admin API.